**Q: My supplier's monthly statement lists a charge I have no invoice for. Claude can just enter it as a bill straight from the statement, right? I'm using the ap-processor skill in Anthropic's small-business plugin.**

No. The skill's rule for Claude is "Never create a bill from a statement line." It treats vendor statements as a tool for finding gaps, not for creating entries. A statement line has no invoice detail, no line items and no tax breakdown, so entering one produces an entry nobody can audit later. For a charge that is on the statement but not in the books, the skill's instruction is to ask the vendor for a copy of the bill.